A developer who wants Claude to answer questions about an 800-page financial report does not have to cram the full text into a single prompt. For each question, the application can locate the most relevant sections of the report and send Claude just those. This approach to handling large documents is called Retrieval Augmented Generation, abbreviated RAG.